`not_applicable` hands the decision to other evidence. In the beta file checks of Claude Enterprise Inference hooks, it is the `sensitivity_labels.type` answer for a kind of file from which Anthropic doesn't read Microsoft Purview labels, such as an image. Labels say nothing about such an upload, so the AI security server chooses allow or deny from the file frame's other fields. It can also use the file's content if the organization sends it, which **Send file content** (off by default) controls. A person can cause this answer by zipping a labeled file.